**Q: Hi! I'm pretty new to this repo. I pushed a commit and expected Claude to take another look, but the check reads "Code review not repeated — earlier findings still open". What does it want from me?**

That title on the **Claude Code Review** check run tells you two things. First, Code Review kept the result of an earlier review after your latest push. Second, findings from that review that were rated Important are still open.

You have two ways forward. One is to push a fix for those findings. The other is to ask for a review anyway by starting a new top-level comment on the pull request with `@claude review`. Since you're new to the repository, note that the comment route requires write, maintain, or admin permission.